Combining overlapping tools is the fix when several tools in a Claude Messages API request do nearly the same job. In that situation a good description can't help much, and Claude has to guess which tools a question needs. The overlapping tools become one tool with a parameter, such as `fields`, that says what to return. Tools that do different jobs stay separate. In a Claude Academy example, four single-fact project tools merged into `lookup_project_status`, the permit and billing tools remained, and six tools became three.